**tl;dv and its connector for Claude**

tl;dv is an AI notetaker and meeting recorder that works with three video-call platforms: Google Meet, Zoom and Microsoft Teams. In the Claude marketplace it appears under the title "tl;dv - AI Note Taker & Meeting Recorder: Transcripts, Summaries & Meeting Minutes", and its tagline reads "Meeting transcripts, notes & action items in Claude".

Two things should be kept apart. One is tl;dv, the service that records meetings and takes notes on them. The other is the tl;dv connector, the link that lets Claude reach that material. The listing's opening line states the purpose of the connector: "Ask Claude about any meeting tl;dv has recorded."

The access that the connector grants is read access, and it applies to what tl;dv has already captured. Four kinds of material are named:

- meeting transcripts
- AI notes
- summaries
- highlights

This material comes from two places. The first is the user's own calls. The second is calls that have been shared across the user's team and company.

The connector provides five tools. Four have names that begin with `get-`, and one begins with `search-`:

- `get-meeting-metadata`
- `get-meeting-notes`
- `get-meeting-transcript`
- `get-user-profile`
- `search-meetings`

A person using the connector asks Claude questions in ordinary language. One sample request in the listing is "Get the transcript from yesterday's product sync."